# Decision guide: one deployment of self-hosted Claude Managed Agents, or several?

With self-hosted Claude Managed Agents you run the server and its workers, the programs that run an agent's shell and file tools in sandboxes. One deployment serves one tenant at one trust level. The choice below depends on what you need to keep apart.

**Why a second environment isn't enough.** Environments inside a deployment don't separate trust levels. The server API key reaches all of them. Any caller who has a role can run sessions in any environment, and those sessions get whatever network and files that environment's workers can reach.

| What must stay apart | What to set up |
| --- | --- |
| Two tenants | One deployment for each, with a database, server API key, and workers of its own |
| Trusted and untrusted code | One deployment for each trust level, set up as for a tenant |
| Workers that reach systems only some callers may use | A separate deployment for that trust level, also set up as for a tenant |
| Callers within one deployment | Single sign-on with roles |

**When a single deployment fits.** If all callers belong to the same tenant and work at the same trust level, keep them in one deployment. Turn on single sign-on, map their groups to the `developer` or `user` role, and reserve the server API key for administrators.

**When it doesn't.** Suppose some workers can reach a build system that only release engineers may use. Placing those workers in their own environment doesn't restrict them, because every caller with a role could still start a session there. Those workers belong in a deployment of their own.